The Claude 4 Invite Contest, a referral drawing for four months of the Max plan, awarded one entry per qualifying referral. A referral qualified when it met two conditions: a unique new user signed up for Claude through the participant's referral link, and that user sent at least one message to Claude. An account created through the link earned nothing for the participant if its owner never sent a message.